**Restricting Claude to a one-token response**

When you want Claude to return no more than one token, the setting to change is the limit on response length. A test question in the Claude Cookbook's retrieval augmented generation (RAG) guide, published July 2, 2024, dealt with exactly this case. Its answer was to use `max_tokens` with a value of 1:

```
"max_tokens": 1
```